**Why a scheduled prompt in Claude Code runs off schedule**

A prompt scheduled inside a Claude Code session may not fire at the minute its schedule names: recurring tasks can begin late and one-shot tasks can begin early. Claude Code does this deliberately to spread out API calls from many sessions, and the mechanism is called jitter. To find the real time, ask Claude to list your tasks and look for `next run` in the rows beneath the `CronList` call, or read the row beneath the original `CronCreate` call, which might say `next run 10:21 AM`. Those times appear only from v2.1.299 onward.